**From manual reflection to automated eval: how Outtake's review loop changed**

Outtake, an AI cybersecurity company, built an autonomous cyber investigator called the Recon Agent on Claude. Anthropic's July 22, 2026 article on the project traces how a manual review of an agent's runs, which it calls a "reflection," becomes an automated check.

**Starting point: a human reads everything.** Early on, the team manually reviewed the Recon Agent's performance every time it ran. Reading a 30-minute transcript of all the agent's actions was brutal and did not scale. Jack Hayford, engineering lead for Outtake's agent platform, said, "In modern agent development, evaluating the output is the most expensive step in the loop."

**Next: the reflection is codified.** An eval is a structured, graded, automatable version of that reflection. The manual reflections serve as the roadmap, and what good looks like gets written down as a repeatable check.

**Then: an agent judges.** With the check in place, an agent can sit in the judge's seat, read the 30-minute transcript and score the run.

**Result: tighter development cycles.** The conventional view treats evals as a quality gate for reliability. The Outtake team's takeaway is that for long-running agents the bigger payoff is speed.

**When to begin.** Hayford said some engineers feel apprehensive about evals because they picture having to build a perfect case. His position is that having some version of evals from the very beginning makes an agent faster to build, however official or "perfect" those evals are.